The Claude API accepts an error result from a tool only when its content is text. Anything else, an image block for example, gets rejected. For developers using the beta tool helpers in the Anthropic TypeScript SDK, this rule decides what goes into `ToolError`, the class thrown from a tool's `run` function to signal failure: pass it a plain string or text blocks.

```typescript
// ToolError comes from "@anthropic-ai/sdk/resources/beta/messages"
throw new ToolError(`Invalid URL: ${input.url}`);
```